**I've built a few MCP clients and want to log which server answered a tool call. Where in the response would I look?**

Check the result's `_meta`. In the example `tools/call` result for Model Context Protocol (MCP) version 2026-07-28, the server identifies itself under the key `io.modelcontextprotocol/serverInfo`, giving a name and a version. That `_meta` object sits inside `result`, next to `resultType`, `content`, and `structuredContent`:

```json
{
  "jsonrpc": "2.0",
  "id": 1,
  "result": {
    "resultType": "complete",
    "content": [
      {
        "type": "text",
        "text": "{\"flights\":[{\"flightNumber\":\"EX101\",\"priceUsd\":640}]}"
      }
    ],
    "structuredContent": {
      "flights": [{ "flightNumber": "EX101", "priceUsd": 640 }]
    },
    "_meta": {
      "io.modelcontextprotocol/serverInfo": {
        "name": "travel-server",
        "version": "1.0.0"
      }
    }
  }
}
```

Here you'd log `travel-server`, version `1.0.0`.